**From `queued` to `starting` in a self-hosted environment**

In a Claude API self-hosted environment, a unit of work waits in a queue with the state `queued`. It leaves the queue and enters the state `starting` once its receipt is acknowledged. The beta endpoint responsible for that transition is Acknowledge Work, at `POST /v1/environments/{environment_id}/work/{work_id}/ack`. With the environment worker that comes pre-built in the SDKs and CLI, the step happens without the developer writing the request.